**Building a meeting bot on Zoom: which SDK is ruled out**

A developer who wants a bot or AI notetaker in a Zoom meeting cannot build it on the SDK used for embedded meetings, because that SDK is for human use cases only. The product in question is the Zoom Meeting SDK. This restriction comes from `ai-companion.md`, a reference file in the meeting-sdk skill of the Zoom plugin for Claude (GitHub repository `anthropics/knowledge-work-plugins`), which names RTMS as the route for bot and automated AI processing.